**My build tool fails under the Claude Code sandbox, and a coworker said the fix is always to throw it into `excludedCommands`. Is that the right first move?**

It should be the second move. A sandboxed command can fail because the program needs a folder or a host (a website or server) that Claude Code's Bash sandbox doesn't allow by default. Grant those first in `~/.claude/settings.json`, because the command then stays sandboxed:

```json
{
  "sandbox": {
    "filesystem": {
      "allowWrite": ["~/.cache/my-tool"]
    },
    "network": {
      "allowedDomains": ["example.com"]
    }
  }
}
```

On Linux and WSL2, create the folder before adding it. Keep allowed folders off your `$PATH` and away from shell startup files, and avoid broad hosts such as `github.com`. Turn to `sandbox.excludedCommands` only if the program still fails, because an excluded command loses every sandbox limit.